Sensitive data can appear in the output that an MCP tunnel writes while it runs, which matters at the moment you escalate a problem. Suppose a Claude Enterprise tunnel still fails after you tried the fix for its error, and you copy a block of output for your Anthropic account team. Check that block line by line before it leaves your hands. The output in question is the tunnel's log lines, one of the items that the account team asks for.